**Q: In what order should I try effort levels on Claude Sonnet 5.6? My instinct is to start at the top and work down until quality drops.**

A: Leave the top for the end. Claude Sonnet 5.6 has five effort levels, set with `output_config.effort`, and `max` is the one to try last. It carries two risks. It can use many more tokens without giving a better result, and it can reach your `max_tokens` limit and return no text at all. That limit is `maxTokens` in the Java and PHP SDKs and `MaxTokens` in C# and Go.

Begin at the default, `medium`, or at `low` if your code ran without thinking, and compare quality and cost on your own tasks.